**Setting `subject_prefix` to `spiffe://prod.example.com/*` got things working quickly. Any reason not to leave it that way?**

Yes: that value matches every workload in the `prod.example.com` trust domain. A Workload Identity Federation rule for the Claude API maps matching SPIFFE identities to an Anthropic service account, so keep its `match` block as tight as your use case permits. To limit the rule to a single workload, give `subject_prefix` the complete SPIFFE ID and drop the trailing `*`:

```json
{
  "match": {
    "subject_prefix": "spiffe://prod.example.com/ns/inference/sa/worker",
    "audience": "https://api.anthropic.com"
  }
}
```

This fragment shows only the rule's `match` block, with the `audience` matcher that every rule should carry.